**Adding a named, colored and tagged Workspace from the shell on Anthropic-managed Google Cloud**

To add a Workspace called "Workspace Name" with the Console color `#6C5BB9` and the tags `env: prod` and `team: platform`, an organization on Google Cloud (Anthropic managed) can run one command. It needs the Google Cloud project in `ANTHROPIC_GOOGLE_CLOUD_PROJECT` and an access token from `gcloud`.

```bash
curl https://claude.googleapis.com/v1/projects/$ANTHROPIC_GOOGLE_CLOUD_PROJECT/locations/global/claudeOrganization/invoke/v1/organizations/workspaces \
    -H 'Content-Type: application/json' \
    -H 'anthropic-version: 2026-10-21' \
    -H "Authorization: Bearer $(gcloud auth application-default print-access-token)" \
    -d '{
          "name": "Workspace Name",
          "display_color": "#6C5BB9",
          "tags": {"env": "prod", "team": "platform"}
        }'
```

This command invokes the Claude API's Create Workspace endpoint, `POST /v1/organizations/workspaces`.